curl's `-G` option, paired with `--data-urlencode`, carries the query in a request for Access Transparency events, the `anthropic_access` records of Anthropic personnel viewing an organization's content. The command below asks the Compliance API Activity Feed for up to 50 of them. A Compliance Access Key, held in an environment variable, goes in the `x-api-key` header.

```bash
curl --fail-with-body -sS -G \
  "https://api.anthropic.com/v1/compliance/activities" \
  --data-urlencode "activity_types[]=anthropic_access" \
  --data-urlencode "limit=50" \
  -H "x-api-key: $ANTHROPIC_COMPLIANCE_ACCESS_KEY" \
  -H "anthropic-version: 2026-10-21"
```